Revoking a compromised AI agent's credentials the moment it fails a challenge is possible when access is re-evaluated beyond a single check at the start of a session. Anthropic describes a model in which every action gets its own authorization decision, informed by threat intelligence and behavioral analytics, and a change in risk indicators ends access immediately. Its guide "Zero Trust for AI agents" calls this continuous authorization with real-time policy evaluation and lists it as the Advanced-tier permission model.